Feeding Claude Code and Cowork events into your own monitoring tools still works in a Claude Enterprise organization under the HIPAA configuration, even though export and sharing features such as transcript export are switched off. The mechanism is OpenTelemetry export. It is marked Not covered under the Business Associate Agreement (BAA), so responsibility for the exported data rests with the organization, and protected health information (PHI) should be kept out. Note the default: Cowork events carry session content unless the organization chooses to exclude it.